`build-manifest.mjs` is the script in Anthropic's claude-for-msft-365-install plugin that generates the Claude Office add-in manifest. Run with the host argument `office`, it produces the manifest for Excel, Word and PowerPoint. The host argument is followed by the output file name, `manifest.xml`, and then by configuration arguments in `key=value` form, such as `gcp_project_id`, `gcp_region` and `auto_connect`.

```bash
node "${CLAUDE_PLUGIN_ROOT}/scripts/build-manifest.mjs" office manifest.xml \
  gcp_project_id=<value> \
  gcp_region=<value> \
  auto_connect=0 \
  ...
```